Mei is a freelance developer with no employer setting rules for her tools, yet opening a bug report in Claude Code for VS Code shows `Feedback is turned off by your organization's policy or this environment's settings.` Months ago she copied a few environment variables from a friend's setup.

Those variables are worth checking. With Claude Code v2.1.284 or later, setting either of these turns feedback off in the Claude Code VS Code extension:

- `DISABLE_FEEDBACK_COMMAND`
- `CLAUDE_CODE_DISABLE_NONESSENTIAL_TRAFFIC`

One of them is enough. While it is set, opening the problem report shows that notice in place of the report. Mei looks through her environment for both names to see whether one of them is the cause. An organization's policy that turns product feedback off produces the same notice for the `/bug` and `/feedback` commands.